A tutoring app sends a student's plain follow-up question to Claude, with no tool output attached, and the Messages API returns a 400 error about a tool result:

```text
messages.2.content.0: a `tool_result` can set `status: "running"`, or follow an earlier result of the same call, only when the call's tool is a custom tool that the request defines.
```

The developer searches the newest message and finds nothing wrong. The path at the start of the error is the clue. For this async tools error, it points to the call's running result, which can be an old one even in a request that sends no new result. Here `messages.2.content.0` is the first block of the third message.

He looks up the tool behind that call. If it is a custom tool whose definition was removed, he restores it. If it isn't a custom tool, one final result replaces the call's results.